**We like to vet each tool before our agent gets it, but someone else runs the MCP server. How do we stay in control?**

Turn everything off by default and opt in by name. Claude Managed Agents (beta) enables all of a Model Context Protocol (MCP) server's tools unless you say otherwise. Setting `default_config.enabled` to `false` on the `mcp_toolset` reverses that, and `configs` lists what you've approved:

```json
{
  "type": "mcp_toolset",
  "mcp_server_name": "github",
  "default_config": { "enabled": false },
  "configs": [{ "name": "add_issue_comment", "enabled": true }]
}
```

Tools that the operator adds afterward stay off until you review and enable them. The same pattern suits a server with many tools when the agent needs only a few.